**The chat message builder in the Zoom Windows Meeting SDK**

Outgoing meeting chat in the Zoom Windows Meeting SDK is assembled with a builder, `IChatMsgInfoBuilder`, which the chat controller (`IMeetingChatController`) returns from `GetChatMessageBuilder()`. The partner-built Zoom plugin in Anthropic's knowledge-work-plugins GitHub repository lists the builder's methods in its Windows chat example.

Four core setters describe what the message says and where it goes. `SetContent(const zchar_t*)` supplies the message text. `SetReceiver(unsigned int)` names the recipient, and the value 0 means everyone. `SetMessageType(SDKChatMessageType)` sets the message type, such as all, individual or waiting room. `SetThreadId(const zchar_t*)` sets the thread ID when the message is a reply.

Other methods decorate part of the text, identified by a start and an end position. The basic text styles are `SetBold(start, end)`, `SetItalic(start, end)`, `SetUnderline(start, end)` and `SetStrikethrough(start, end)`. Lists and quotes follow the same two-argument shape: `SetBulletedList(start, end)` applies a bulleted list style, `SetNumberedList(start, end)` applies a numbered list style, and `SetQuotePosition(start, end)` applies a quote style.

Three methods finish or reset the work. `Build()` produces the `IChatMsgInfo` object that the controller's `SendChatMsgTo` method accepts. `ClearStyles()` clears all styles, and `Clear()` clears all properties. One builder can serve several messages, provided that `Clear()` is called between them.

```cpp
IChatMsgInfoBuilder* builder = g_chatController->GetChatMessageBuilder();
builder->SetContent(message);
builder->SetReceiver(0);  // 0 = everyone
builder->SetMessageType(SDKChatMessageType_To_All);
IChatMsgInfo* msgInfo = builder->Build();
```

In this code, `g_chatController` is a pointer to the `IMeetingChatController`, and `message` is a `const wchar_t*`.